Limited access is the status that Claude Platform gives to Claude Mythos 5.2, Claude Mythos 5.1 and Claude Mythos 5. It means that only organizations verified through one of Anthropic's verification programs can use these models. The Cyber Verification Program is one example of such a program. An organization that wants a Mythos model requests access by applying to the program that covers its use case.